The Messages API offers web domain restrictions with Available status, for all models, on five platforms: the Claude API, Claude Platform on AWS, Claude Models on Google Cloud (Anthropic managed), Claude Models on Google Cloud (Google managed), and Microsoft Foundry. On any of them, a developer sets `allowed_domains` or `blocked_domains` on the `web_search` or `web_fetch` tool in the request to control which sites Claude's web tools can reach.